Claude Code cloud sessions, which run Claude Code on a cloud VM against a cloned GitHub repository, fit four kinds of work well. Independent tasks can run in parallel, each with its own session and branch, so there are no multiple worktrees to manage. Repositories you haven't checked out are usable because every session clones the repo fresh. Well-defined tasks that need little steering can be submitted and reviewed when Claude finishes. Code questions and codebase exploration also work, such as tracing how a feature is implemented.